**Access boundaries for custom Agent Skills on the Claude API and Google Cloud**

Two teams, pricing and support, each maintain a custom Agent Skill, meaning a package of instructions and resources that they wrote for Claude. They would like each Skill to stay with its own team. What achieves this depends on the platform.

On the Claude API, the unit of sharing is the workspace. Once a Skill is uploaded, all members of that workspace can access it. If both teams work in one workspace, each can reach the other's Skill.

Claude Models on Google Cloud (Anthropic managed) looks similar at first, since every Skill there belongs to exactly one workspace. Permissions follow a different line, however. An IAM role, the Google Cloud grant of permissions, covers every workspace in the Google Cloud project. Giving pricing and support a workspace apiece inside one project therefore does not separate who can read, use, or manage their Skills. Keeping access apart takes two projects.

| Platform | Where a Skill sits | Who can reach it |
|---|---|---|
| Claude API | Workspace | Every workspace member |
| Claude Models on Google Cloud (Anthropic managed) | One workspace | Set by IAM roles that span all workspaces in the project |

Product surfaces form another boundary. Custom Skills do not sync between claude.ai, the API, and Claude Code. A support lead who opens claude.ai won't find a Skill that was uploaded through the API, and one added on claude.ai needs its own API upload. Claude Code reads Skills from the filesystem, independently of both.

Sharing scope has no bearing on data retention. Agent Skills falls outside zero data retention (ZDR) arrangements, and Anthropic's standard data retention policy governs both Skill definitions and execution data.